Telling apart a skill that a person started from one that Claude started is possible in a Claude Code hook that guards load-time shell commands. A typed skill name and a skill name sent by an Agent SDK app both arrive as `"user"`. An invocation by Claude and one by a session-scoped scheduled task both arrive as `"claude"`. Anything else, such as a subagent preloading the skill, is reported as `"other"`. The value sits in the `invoked_by` field of `PreSkillShellCommand` input, an event available from v2.1.332.